**Q: I'm new to all this and mostly care about individual files. If I add iManage Work to Claude, which of its tools deal with documents?**

Several tools in the iManage Work Connector for MCP concern documents. The connector links iManage content to Claude through MCP, an open protocol, and its Claude marketplace listing shows 14 tools in total. The document-related ones include these five, each with "document" in its name:

- `download_document`
- `get_document_profile`
- `get_document_versions`
- `get_recent_documents`
- `get_rows_from_csv_document`

Going by the names, they cover downloading a document, its profile, its versions, recent documents and rows from a CSV document.